A language school's developer kicks off a lesson-planning agent and stares at a quiet terminal. To find out what it is doing, she has been adding print statements for event after event, and a teacher beside her wants to follow along too.

A Claude Managed Agents session, meaning a single run of an agent, can be watched live in Console. The address is built from the session's ID, so her Python code prints it right after `sessions.create()` returns:

```python
print(f"https://platform.claude.com/workspaces/default/agents/sessions/{session.id}")
```

The `default` segment stands for the workspace slug, and she swaps in her own workspace's slug. For a scheduled deployment, the ID for this URL comes from the `session_id` on a `deployment_runs` entry.